**Granting GitHub Enterprise repositories in a Claude Tag bundle**

*Q: Enterprise host is registered. Where do I pick its repos for Claude Tag?*

Use the dialog for adding a repository to a bundle. A bundle is where repositories are granted, and a granted repository becomes available to Claude in any channel where that bundle applies. After you register the GitHub Enterprise host, that dialog shows a **GitHub instance** picker. Select your host in the picker to grant its repositories. The grant makes a repository available but doesn't clone it into a session. Claude clones it when the request names it, or when someone in the thread says which repository to add.